Searching each workspace's settings turns up nothing for the administrator of a translation agency's document tool on Claude Platform. He wants to link a Google Cloud Storage bucket so that Claude's safety records land in the agency's own account.

The feature is customer-owned storage, part of Enterprise Frontier Safeguards (EFS, in beta), and an Organization Admin starts it from the Data retention page of the Claude Console at `platform.claude.com/data-controls/retention`. He first confirms that he is in the Anthropic organization whose workspaces will use the bucket. Then he selects **Organization** at the top of the page and clicks **Connect storage**. On Claude Platform, the dialog offers a provider choice, where he picks **Google Cloud Storage**.

Some situations call for his Anthropic account team: **Connect storage** is missing or unavailable, or **Google Cloud Storage** is marked **Not available yet**.